Combining an end customer's project with an application inference profile in a single Amazon Bedrock request isn't allowed under Enterprise Frontier Safeguards (EFS). Every EFS request to Claude has to name the project, so a platform's EFS traffic goes without application inference profiles. When the calling code is built on an AWS SDK, the project's ID is supplied under the name `projectIdentifier`.